An advisor doesn't need to be led in chat through a table and a flag list that they can read in the file. After an estate brief is written, Claude is therefore told to leave the comparison table and flags where they are and to begin its reply by repeating the brief's Executive Summary, sentence for sentence, without composing a new one. The estate-and-tax-brief skill in Anthropic's Claude for Financial Advisors plugin calls this the Summary-First Convention.